**The last `fallback` block as a boundary**

The last `fallback` block in an assistant turn splits the turn in two when it is sent back to the Claude API under server-side fallback (beta). A `fallback` block marks where one model declined and another took over. Whatever follows the last one is kept whole. Whatever precedes it is kept or dropped according to block type. Such earlier blocks need this filtering only after a refusal partway through a stream. Requests that enable Resumable Messages follow different rules about which blocks stay in `content`.